**Q: Our Team plan admin had already configured a default permission mode for Claude Code through managed settings. Am I right that Anthropic's August 2026 switch to auto mode left us alone?**

You're right. When Anthropic announced on August 7, 2026 that auto mode would become the Claude Code default, it said nothing would change for users whose Team admin had set a default in managed settings. The automatic move to auto mode, where a classifier reviews each tool call instead of prompting you for approval, was for Pro, Max, Ultra, and Team users who hadn't set a default permission mode. Admins pin an organization-wide default with the `defaultMode` setting in managed settings.